"Which worker flag keeps one session's shell away from another's?" asks an engineer building a data-cleaning agent for a car-wash chain's loyalty app. She has been searching in the wrong place.

With self-hosted Claude Managed Agents, a worker is the program that takes work from your server and runs the agent's shell and file tools. It does not isolate the agent's `bash` tool, which is a real shell carrying the worker process's permissions and network access. The isolation comes from whatever the worker runs in.

Two setups supply that boundary: the Docker Compose stack and the `cma-sandboxes` Helm chart. They start each session's worker in a container or pod of its own, so two sessions cleaning loyalty data get separate ones. If she starts workers herself instead, the boundary is hers to provide, with a disposable container or VM that holds nothing she needs to protect.